The status **Waiting for verification** marks a cloud account that has no link yet. Open the account from the **Linked accounts** page of Claude Platform's Verification Portal and click **Continue verification** to carry on. Until verification succeeds, your attempt is stored in your browser and nowhere else, which is why other admins see that AWS account, Google Cloud project or Azure subscription as not linked.